Dario wants Claude Code to reach `packages/shared/` while he works in `packages/api/`. He is about to list the folder in his settings and hesitates over how to spell the path. Should it be `packages/shared`, as seen from the top of the repository, or `../shared`?

In Claude Code's `permissions.additionalDirectories` setting, which lists directories outside the working directory that Claude may read and edit, relative paths resolve against the directory you start Claude from. Dario runs `claude` inside `packages/api/`, so the sibling is one level up and across:

```json
{
  "permissions": {
    "additionalDirectories": ["../shared"]
  }
}
```

Starting from `packages/api/`, `../shared` points to `packages/shared/`. This differs from the `worktree.sparsePaths` setting, whose paths are relative to the repository root, so Dario should not copy path spellings from one setting to the other.